**Q: When a user message for Claude's computer use tool has both a screenshot and "click the Export button", which block goes first?**

Put the text first. In the user turn's `content` array, the instruction should be the earlier block and the screenshot `image` block should follow it. Arranged that way, the model, for example Claude Opus 5.5 on the Claude API with `computer_toolset_20260801`, receives the description of the target before the image is processed, and click accuracy improves. In your case the first element is the text "Click the Export button", and the second is the screenshot. If your code currently appends the instruction after the image, swap the two.